A financial analyst is writing one Claude Code plugin command that must both run an analysis script and read a report template, each bundled with the plugin. She is unsure whether a single way of writing the path serves both jobs.

It does. Per the plugin-dev command-development reference in anthropics/claude-plugins-official, `${CLAUDE_PLUGIN_ROOT}`, the variable holding the plugin directory's absolute path, expands in bash execution (an exclamation mark followed by a backticked command) and in file references (a path after `@`):

```markdown
---
description: Analyze using plugin script
allowed-tools: Bash(node:*), Read
---

Run analysis: !`node ${CLAUDE_PLUGIN_ROOT}/scripts/analyze.js`

Read template: @${CLAUDE_PLUGIN_ROOT}/templates/report.md
```

The two lines expand to:

```
Run analysis: !`node /path/to/plugins/plugin-name/scripts/analyze.js`

Read template: @/path/to/plugins/plugin-name/templates/report.md
```

In both cases the variable is replaced by the folder where the plugin is installed, and the rest of the path stays as she wrote it.